**Q: I'm new to the binder-gauntlet skill. Once I've pasted the design brief into Claude Code, do I have to sit there and supervise it?**

No. Anthropic's Binder Gauntlet guide, in the anthropics/life-sciences repository, says you do not need to watch. On Route A, where Claude Code runs on a GPU machine you control, the guide describes the opening sequence this way. Claude reads `TOOLS.md`, the file in which you state where GPU work runs and how each tool is called, along with the target structures. Within a few minutes it reports the binding site it chose. Next it runs the controls, your reference sequences, through the screen, and then it starts the first generator batches. If Claude asks you a question, answer it. Otherwise, let it work.